# Questions and answers: what Claude Code does when a setting is absent or removed

**I never wrote `fastMode` anywhere. Is fast mode on?**
No. An unset `fastMode` leaves fast mode off, the same outcome as `false`. The value `true`, in a user, project, local or managed file, turns it on where it's available. Fast mode is meant for interactive work such as live debugging, where extra speed justifies paying more per token.

**We turned `fastModePerSessionOptIn` off. Must everyone save their fast mode preference again?**
They don't need to. While that key was `true` and people had to run `/fast` in each session, Claude Code kept `fastMode` in their user settings. With the key off, new sessions on a supported model start in fast mode again. Fable 5.2 keeps its own condition: fast mode must have been turned on while using Fable 5.2.

**What language are session titles in if `language` is missing?**
Auto-generated titles match the language of the conversation. Setting `language`, as in `{"language": "japanese"}`, makes titles use that language, and it sets the voice dictation language too. Dictation differs from responses in having a fixed list of supported languages.

**With no `model` key, which model runs?**
The `--model` flag comes first and `ANTHROPIC_MODEL` second; either would beat a `model` key for that session anyway, including a managed one, within any `availableModels` list. `ANTHROPIC_DEFAULT_MODEL` ranks below the `model` key and is used only when nothing else has chosen a model. The unset default for `model` is your account's default model.